**Q: I typed a message on the Claude Desktop home screen expecting an ordinary chat, but it opened a Cowork session. We're on Claude for Government. Is something broken?**

That can be the expected behavior. When Claude Desktop on Claude for Government uses the Standard home, a message sent from the home screen starts a Cowork session, provided the device can run Cowork. Cowork is the mode for longer tasks with a local workspace folder, while Chat is the mode for simple conversations. Both conditions matter here: the home is the Standard one, and your device is capable of running Cowork. If both are true for you, a Cowork session is what the home screen is meant to start.